Incident scribe and parallel investigator is a role for a model described in Anthropic's post "Preparing your security program for AI-accelerated offense." During an active incident, the model can take contemporaneous notes, timestamp artifacts as they are collected, and pursue independent investigation tracks the responder has not gotten to yet. Once the incident closes, it can draft the postmortem from the transcript. Anthropic calls this the least glamorous application of frontier models to security work but probably the highest-impact one.